A contractor building a restaurant-reservation bot is about to save Anthropic's setup file into the client's main infrastructure directory, next to dozens of other `.tf` files, and guess at the command-line arguments.

The file is for customer-owned storage on Google Cloud, the Enterprise Frontier Safeguards (EFS, in beta) feature that keeps Sealed Safety Data in the customer's own bucket. It belongs in an empty folder, and no guessing is needed. In the Claude Console's **Connect storage** dialog, once the project number, bucket name and region are set, she does the following:

1. Select **Terraform**.
2. Enter the project's ID, which this step asks for even though the earlier step took the project's number.
3. Download `customer-bucket-setup-gcs.tf` to an empty folder.
4. Run the commands from inside that folder.

The dialog displays the two `terraform` commands with her own values already filled in.